The Claude Opus 4.8 Build Day hackathon had three winning teams, which Anthropic named in an article dated June 17, 2026. Tekton, built by Holly Tang and Austin Burgess, took first place. Sim Francisco, from Tanmayi Priya Dasari and Tejas Prabhune, came second. Third place went to Custom Universe, the work of Jake Stevens and Mauricio Pereira.